**During our busiest hours, Claude apps gateway responses take ages to start, and some end in a 502 `all upstreams failed`. That has to be a provider outage, doesn't it? Except the provider looks healthy.**

With a healthy upstream, the bottleneck is in the gateway itself. Each replica limits how many requests it sends upstream at the same time. When more requests are open than that limit allows, the surplus waits inside the gateway, so responses start late, seem to hang, or fail with that 502.

Confirm it by searching the gateway log for a warning containing `client requests are open`. Then either run more replicas or increase the concurrent upstream request limit on each replica.